The `/client-comms-log` skill in the legal-clinic plugin, from Anthropic's anthropics/claude-for-legal repository, lists supervision visibility among the reasons a law school clinic keeps a client communications log. The skill holds that the log exposes patterns which individual students might not flag on their own. It illustrates the idea with one case: five unreturned voicemails over six weeks is a pattern.